Linked billing's deprecated scope, `org:billing_attribution`, can appear on OAuth apps that were created before `billing:attribution` existed. Linked billing is the Claude Platform OAuth beta through which customers pay for a product's Claude usage from their own Claude organization. An app that still has the deprecated scope can remove it on the **Permissions** tab in the Claude Console, but that removal is final: the scope can't be added to the app again afterward.